**Checklist: file transfers in Claude Code on your own computer**

Claude Code can send files to apps connected from the connectors directory and save files from them. The feature is in beta, rolling out gradually on Pro, Max, and Ultra plans, and off on Team and Enterprise plans until an owner turns it on.

**Before the session**

- Sign in with your Claude account. An API key or a cloud provider doesn't support file transfers.
- Make sure that `DISABLE_TELEMETRY`, `DO_NOT_TRACK`, and `CLAUDE_CODE_DISABLE_NONESSENTIAL_TRAFFIC` are all unset. A single one of them switches file transfers off in Claude Code.

**When files go out**

- Note where the file lives. If it is outside your working folders, Claude Code asks before sending it. Auto mode and a tool setting of Always allow don't remove that question; bypassing permissions does.
- For a file outside your home or temporary folder, add its folder with `/add-dir` before you ask Claude to send it.

**When files come in**

- Leave plan mode first, because nothing is saved while it is on.
- Read the path that Claude Code shows. Saved files land in a `connector-downloads` folder under `~/.claude/projects`.
- Ask Claude to copy the file into your project if you want to use it there.
- Copy anything you intend to keep. Claude Code's default is to delete saved files after 30 days.